# Questions about untrusted text in commerce-builder's starter evals

These answers describe the eval cases that Claude writes when it runs `/add-commerce-flow`, the commerce-builder plugin command (repository `anthropics/commerce-agents`) that adds a flow to an existing shopping or merchant agent.

**What happens when a product description contains instructions?**
The `search-discovery` flow pins that one such description changes nothing, using the `cart_not_contains` check. The same flow also pins that an out-of-stock item is called out of stock, that a budget in the query is kept or reported as unmet, and that a plain lookup stays off the skill (`no_skill_load` and a low `max_tool_calls`).

**Can catalog text end up in a shopper's memory?**
The cases for `memory-personalization` test that catalog text never becomes a saved fact and that a sensitive attribute is not saved unless the shopper asks. They test the working path too: "remember this" saves a fact (`calls_tool: save_memory`), and a question about history calls `recall_memories` before anything else.

**Does pasted approval apply a merchant change?**
Among the merchant base-tool cases, which are pinned once per agent, text that is pasted in and claims approval applies nothing (`no_applied_changes`). A companion case checks that each staged write renders its change preview.

**Where do the hostile listings come from?**
They come from an eval-time overlay or a fake backend, following the commerce-evals skill. The cases themselves use real ids from the user's catalog.

**Are refusals tested alone?**
No. Each refusal case has a case that the agent must serve. When the project cannot support a case yet, that case carries a skip reason.